Suppose a university has a legitimate need to reach data in its Claude for Education accounts. By default it will find three capabilities turned off: the Audit Log, Thumbs Feedback and Primary Owner Data Exports. The request to change this comes from the organization's designated Primary Owner, who manages the accounts and their data. To ask for access and have it enabled, that person contacts Anthropic support.